**Q: Do two sessions of the same agent see each other's files? And does a session start from an empty folder after every pause? This is self-hosted Claude Managed Agents on Kubernetes.**

No to both. On Kubernetes and on Docker Compose, every session gets a `/workspace` volume of its own, so one session's working directory is separate from another's.

The volume also outlives any single sandbox. A sandbox stops when its session goes idle, and the sandbox that runs the session next finds the same files in `/workspace`. That lasts as long as the volume exists. On Kubernetes it stays until the session ends or passes an idle limit that you set, while Docker Compose removes volumes on its own schedule, for example within about 1 hour of archiving.